**Q: New Cowork plugin: commands or skills?**

Skills, in most cases. The create-cowork-plugin skill in Anthropic's knowledge-work-plugins repository labels commands as legacy and says to prefer `skills/*/SKILL.md` for new plugins. Its reason is that the Cowork UI now presents commands and skills as a single "Skills" concept. The `commands/` format has not stopped working, but the skill advises using it only when you specifically need the single-file format with `$ARGUMENTS`/`$1` substitution, which inserts the arguments given to the command, and inline bash execution.